"No grant search should cost us more than about twenty-five dollars," the director of a small nonprofit tells the volunteer who maintains its Python tooling. The volunteer already has an agent and an environment set up in Claude Managed Agents and needs to know where that number goes.

It goes in the `budget` argument when the session is created:

```python
session = client.beta.sessions.create(
    agent=AGENT_ID,
    environment_id=ENVIRONMENT_ID,
    budget={
        "type": "limit",
        "max_list_cost": {"amount": "2500", "currency": "USD"},
    },
)
```

The `type` is always `"limit"`. The amount is written in cents, so `"2500"` caps the session's list cost at $25.00. List cost is the session's consumption priced at public list rates. The budget has to be passed in this create call, because adding one to a session that was created without it returns a 400. The request that crosses the cap completes, so the final figure can land somewhat above $25.00.